A lab informatics lead asks Claude for new code to read an instrument's export format, and he wants to know what groundwork comes first. With the instrument-data-to-allotrope skill from Anthropic's bio-research plugin, which converts instrument files to Allotrope Simple Model (ASM) format, a pre-parsing checklist applies. Before writing a custom parser, Claude is told to always do four things:

1. Check whether the allotropy library supports the instrument, and use the native parser if one is available.
2. Find a reference ASM file, either in `references/examples/` or by asking the user.
3. Review the instrument-specific guide in `references/instrument_guides/`.
4. Validate against the reference by running `validate_asm.py --reference <file>`.

The first step can make custom code unnecessary. For the second, the lead may be asked to supply a reference file, which the fourth step then uses:

```bash
python scripts/validate_asm.py output.json --reference known_good.json
```